**Q: We'd like PagerDuty to know whenever we ship a deploy or alter some configuration. I'm guessing there's a dedicated events endpoint for that, apart from the alert one. Is that right?**

Yes. PagerDuty Events API v2 has `POST /v2/change/enqueue`, which submits a change event, meaning a record of something like a deploy or a config change. It is distinct from `POST /v2/enqueue`, which triggers, acknowledges or resolves alerts. The endpoint reference in the claude-tag-plugins `pagerduty-api` skill lists the fields of the change event body in this shorthand:

```
{"routing_key","payload":{"summary","source","timestamp","custom_details"},"links":[{"href","text"}]}
```

At the top level sit `routing_key`, a `payload` object and a `links` array. The payload holds `summary`, `source`, `timestamp` and `custom_details`, and each link is an object with `href` and `text`.